Hours into a large migration, a backend developer's Claude Code session tries to summarize its long conversation and shows a server error. She is puzzled, because she configured backup models with `--fallback-model` and expected one to step in.

Her list is a fallback model chain, and it does cover compaction, the step in which Claude Code summarizes the conversation. One rule narrows it: during compaction, Claude Code won't fall back to a model whose context window is smaller than the primary model's. Summarizing on such a model would first cut off part of the conversation.

When every model in the chain has a smaller window, compaction shows the original error, and she can retry. To give compaction somewhere to go, she should put at least one model in `--fallback-model` or the `fallbackModel` setting whose context window is no smaller than her primary model's.